Retrieving, filtering, and paging through the shared Activity Feed (`GET /v1/compliance/activities`) works with either of two key types, provided the key carries `read:compliance_activities`. One is the Admin API key and the other is the Compliance Access Key, which has scoped permissions. Key creation follows enabling the Compliance API for the organization. On Claude Platform on AWS and Claude Models on Google Cloud (Anthropic managed), platform credentials replace these keys.